The `required` setting of Jackson's `@JsonProperty` annotation is ignored when it is `false` and the Claude Java SDK is deriving a JSON schema for structured outputs from a class.

```java
static class Contact {
    public String name;

    @JsonProperty(required = false)
    public String nickname;
}
```

In the schema generated from `Contact`, `nickname` is marked as required exactly like `name`. Class-derived schemas in this SDK treat all properties that way, with or without the annotation.